**I thought Curative, the company in Anthropic's customer story about provider-contracting agents, had always been a health insurer. Is that right?**

No, it began as a lab startup. Fred Turner (CEO), Isaac Turner (CTO) and Tami Wilson-Ciranna (President) founded Curative in 2020, and by the company's internal estimates it ended up processing 10% of all US COVID-19 tests. The health plan launched in 2022. As Anthropic's November 10, 2026 article describes it, Curative sells health insurance to employers, and members pay $0 copays and $0 deductibles for in-network care. Those $0 terms carry a condition: they apply once members complete what Curative calls a Baseline Visit.